**Can I run a script when a subagent kicks off or finishes in Claude Code?**

Yes. A subagent is a specialized assistant that works in its own context window, and Claude Code exposes two events from its lifecycle to hooks that you configure in `settings.json`. Those hooks respond in the main session. `SubagentStart` fires when a subagent begins execution, and `SubagentStop` fires when a subagent completes.

Each event accepts a matcher whose input is the agent type name, so you can aim a hook at particular agent types instead of all of them. One caveat applies: the `web-fetch` subagent is an exception to how these two hooks work, so don't assume it follows the same pattern as your other subagents.